A dead effort dial is the condition in which moving a Claude model to a higher effort setting leaves realized thinking tokens unchanged. A model × effort cost walk, where each row is a model and a step right raises effort, checks for it before crediting any rightward step. If the dial is dead for that model family, the cells further right are the same cell at a higher price, and the row should be treated as exhausted.